**The key advantage of computer use for QA**

Computer use lets Claude operate a user interface directly, and its key advantage for quality assurance (QA) testing has two parts. Claude can catch issues that you might miss during manual testing, and it can run the same tests consistently every time you change your code. That benefit does not remove the need for a human check: review what Claude reports and verify important results manually.